**Can you show the exit condition side by side, Messages API loop versus Claude Managed Agents, in Python?**

With the Messages API, your loop inspects each response and stops on the `end_turn` stop reason:

```python
if response.stop_reason == "end_turn":
    break
```

After migrating to Claude Managed Agents (beta), you iterate over the session's event stream and look at each event's type:

```python
with client.beta.sessions.events.stream(session.id) as stream:
    client.beta.sessions.events.send(
        session.id,
        events=[{"type": "user.message", "content": [{"type": "text", "text": task}]}],
    )
    for event in stream:
        if event.type == "session.status_idle":
            break
```

The session emits `session.status_idle` once the agent has nothing more to do. Your code no longer decides that the work is finished. It reads that signal from the stream and leaves the `for` loop.